**Comparing the Question Types That investigation-query Handles**

The `investigation-query` skill belongs to the Employment Counsel Plugin (employment-legal) in Anthropic's claude-for-legal GitHub repository. It answers questions against an open investigation log, the set of entries recorded for a matter. Its description lists four subjects, and its three example questions line up with three of them.

| Subject named in the description | Matching example question in the skill |
|---|---|
| What witnesses said | "What did the respondent say about the December team dinner?" |
| Where accounts conflict | "Where do the complainant's and respondent's accounts conflict?" |
| What gaps exist | "What do we still need?" |
| The strongest evidence on each issue | No example is given |

The three examples differ in scope. The first asks about one person's statements on one event. The second sets two accounts side by side, those of the complainant and the respondent, and asks where they disagree. The third names no person or event and asks about what the record lacks.

Gaps come up in two ways. An attorney can ask about them directly, as the third example does. They can also surface when a question finds no match: if the log holds nothing relevant to what was asked, the skill directs Claude to say so explicitly and to offer to flag the topic as a gap. The wording it supplies for that case is "I have not seen any information on [topic] in this investigation log ([N] entries reviewed)", a sentence that reports both the topic searched for and the count of entries reviewed.